# Troubleshooting: managed-auth counts are null in Get Connector Usage

**Applies to:** `GET /v1/organizations/analytics/connectors` in the Claude API (Claude Enterprise plan, API key with the `read:analytics` scope).

**Symptom:** `managed_auth_distinct_user_count` and `individual_auth_distinct_user_count` come back null for a connector that people use.

**Background:** The first field counts distinct users whose use ran on Enterprise Managed Auth, an organization-managed credential provisioned through the organization's identity provider. It is read from the token record that each request used. The second counts distinct users on their own individual credential, connected through their own consent flow, under the same measurement, attribution and null rules. A null never stands for zero users. Once credentialed requests or mint events are observed and attributed, both fields populate and an empty bucket shows 0.

**Causes to check:**

1. Managed-auth reporting is not enabled for the organization.
2. The day is before 2026-07-01. The backing data starts on that day and was not backfilled.
3. The value cannot be attributed to the row.
4. The day had no credentialed requests and no managed-token mint events. A mint event is a managed credential being provisioned for a user's use of the connector.
5. The request groups or filters by `product`, and mint events were the only auth activity. Mint events identify a user but not a surface. They count as observed activity on `user_id` and `rbac_group_id` cuts, attributed to the user who received the credential, and never on a `product` cut.
6. A `starting_date`/`ending_date` range begins before 2026-07-01. Such a range returns null for every managed-auth field, not a partial figure.

**Fix for the range case:** Start the window on or after 2026-07-01. Both fields are then computed exactly, as distinct users with at least one qualifying day, and the null-versus-0 and mint-event rules apply to the window in place of the day.